**One of our workflow runs fans out to a huge number of agents and dies with an error. Is there a ceiling? This is self-hosted Claude Managed Agents.**

Yes. `workflows.max_agents_per_run` (`CMA_WORKFLOWS__MAX_AGENTS_PER_RUN`) limits how many agents a single dynamic workflow run can start in total, and its default is `1000`. A run that asks for more than the limit ends in an error.

How far you can raise it depends on the server's store backend. With `store.backend: postgres` the highest value is `10000`, and with `memory` it is `2000`. The lowest value is `1`. This setting counts every agent that the run starts, and a different setting, `workflows.max_live_threads_per_run`, governs how many exist at once.